Impatient customers of Beatriz's booking bot double-tap the send button. The first message goes through, and the second comes back at once with HTTP 400 while the first reply is still being produced.

The bot uses Threads in the Claude API's Messages API (`POST /v1/messages`), where `previous_message_id` names the response that a request continues. The code in `error.details.error_code` is `thread_continue_in_flight`: another request is still continuing from the same `previous_message_id`.

Beatriz has two options. She can wait for the first request to complete and then continue from its response `id`. Or she can replay the full conversation with this field in the request body:

```json
{"thread": {"type": "create"}}
```

Queuing the second message until the first finishes fits her double-tap case.